Enrolling a student on a language school's platform takes two steps: create the account, then assign a class to that account. The developer gave Claude a tool for each step and wants those calls made one at a time, because the second depends on the first. Their current workaround is a sentence in the prompt asking Claude to go slowly.

Claude Platform treats this as a matter of parallel tool use, meaning tool calls that Claude makes in parallel instead of in sequence. Parallel tool calls can be enabled, and they can be disabled. For the enrolment flow, disabling them matches the goal, since the account has to exist before the class assignment. A different screen in the same product, such as one that fetches the timetables of several teachers independently, is a case where the developer could enable parallel tool calls.